# Two places to switch prompt capture on or off

A team tracing Claude API traffic with OpenTelemetry can get spans (the steps of a trace) from two emitters: the Anthropic SDK and the API itself. Whether those spans contain prompts and responses is decided for each SDK client and for each destination. For API traces, the choice is made in the Console at the moment the destination is added. For SDK traces, it belongs in the client's configuration. In both places the setting is called the content mode.